**Q: I figured the emails from canva-creator would read like a standard newsletter, with a few calls to action and lines pointing to the pictures. Have I got that right?**

No, the canva-creator skill in Anthropic's small-business plugin steers away from all three. It tells Claude to use the same tone markers as the social copy, on the reasoning that owners want their emails to sound like them, not like a templated newsletter.

Each email carries only one CTA (call to action): Claude is to pick the most important action and lead with it. Image references such as "see image above" are ruled out too. Owners who want visuals add them in their own email tool.